Whether dropping the `enabled` filter gets a failed Connector listing to work is something the Claude API states directly. `GET /v1/organizations/connectors` can fail with HTTP 400 over too many connectors or, when filtering by the on/off switch, too many tool restrictions. Retrying is of no use, but the message in that `too_many_connectors` error tells the caller if a listing without `enabled` will help. Connectors are remote MCP servers added for members of Claude Enterprise organizations. The beta API is not offered to Claude Console organizations or organizations with HIPAA readiness enabled.